**Guest Lecture Series: Leadership in Engineering**

Among the webinar series that Anthropic hosts on claude.com is one titled "Guest Lecture Series: Leadership in Engineering." Its stated subject is "Lessons on leading engineering teams, roadmap decisions, and career paths in the AI era." Three themes sit in that description: how to lead a team of engineers, how to decide what goes on a roadmap, and how careers in engineering develop now that AI is part of the work.

The intended audience is engineering leaders whose roles are changing with AI. Anthropic describes that change as reaching from the way these leaders plan roadmaps to the way they make decisions.

As the word "guest" in the title indicates, the speakers come by invitation. Anthropic says it has invited leaders who have built and scaled engineering organizations at "some of the world's most influential technology companies." That phrase is Anthropic's own characterization of where the speakers have worked. The invited leaders are asked to share the lessons that have helped them lead through the shift that AI has brought to their roles.

A disclaimer is attached to the whole series: "Views expressed are the speakers' own, not Anthropic's." An opinion voiced in one of these lectures on roadmaps, teams or careers therefore belongs to the guest who gave it and is not a statement of Anthropic's position.